**Claude Tag usage page: what the per-channel breakdown leaves out**

The per-channel breakdown on the Claude Tag usage page, at `claude.ai/admin-settings/usage/claude-tag`, lists Slack channels only. One-to-one DMs from workspace members who haven't connected a Claude account aren't channels, so their usage doesn't appear in it. That usage is still billed to your organization's usage balance, and it counts toward your organization's spend limit along with channel work.